`helm template` runs the settings checks of the `cma-sandboxes` chart, which installs self-hosted Claude Managed Agents sandboxes on Kubernetes, and prints the resulting objects without touching the cluster:

```sh
helm template cma oci://us-docker.pkg.dev/anthropic-public-registry/sandboxes/charts/cma-sandboxes --version <version> --namespace cma -f cma-values.yaml
```

When `platform` is `gke`, the command writes the sandbox template and the warm pool at API version `v1alpha1`. A GKE cluster that serves `v1beta1` needs one more flag: `--api-versions extensions.agents.x-k8s.io/v1beta1`.